`claude-mythos-5-2` is the model ID for Claude Mythos 5.2, and it replaces `claude-mythos-5-1` when code migrates from Claude Mythos 5.1. In Python the edit is one line:

```python
model = "claude-mythos-5-1"  # Before
model = "claude-mythos-5-2"  # After
```

Code that uses the advisor tool (in beta) has a second model name to update. When Claude Mythos 5.2 is the executor, meaning the model that calls the advisor, the advisor's `model` must be `claude-mythos-5-2` or `claude-fable-5-2`.